Stream-handling code shouldn't assume that every tool block from the Claude API gets closed, or that every call Claude began shows up in the result. If the response stops early while one call fails to match its schema, that call is dropped along with all later ones, and its streamed block may remain open. The behavior belongs to strict tool use (`strict: true` on a tool), part of Claude structured outputs. Execute tools only on the `tool_use` stop reason.